**Q: How does Claude's prompt cache work mechanically? Does the first request skip anything?**

The first request skips nothing. With prompt caching in the Claude API, Claude performs all its usual preprocessing on the initial request: tokenizing the prompt, creating embeddings and adding context. The difference comes afterward, when the results go into a cache instead of being thrown away.

Think of the cache as a lookup table. One side holds a message, such as a request to summarize a long text, and the other side holds the work already done on it. When that message appears again in a later request, Claude finds the match and reuses the stored work. By default, cached content lives for 5 minutes, so the repeat has to arrive in time.